A senior support specialist notices that her company's bot handles the easy questions but leaves her team every case that needs investigation, a fix and some care for an upset customer. She wonders whether any vendor aims at those harder cases. Assembled, whose Assist product relies on Claude, says it does. In Anthropic's case study, co-founder John Wang said many new players oversimplify support: "They throw AI agents in the mix and think that will solve everything." Instead of deflecting low value, low complexity work, he said, Assembled has focused on building systems to better resolve so-called Tier 2+ complexity issues, which he defined as "issues that require analysis, actions, and empathy." Wang said some of these can be automated end-to-end, while others involve giving human agents "AI superpowers."